**Jira webhook didn't arrive. Anywhere to see what failed?**

Yes, the Jira Cloud REST API has an endpoint for that. A call to `GET /rest/api/3/webhook/failed` returns recent failed webhook deliveries. The jira-api skill in Anthropic's claude-tag-plugins repository lists it in its endpoint reference next to the two other webhook entries: `/rest/api/3/webhook` for dynamic webhooks registered by OAuth2/Connect apps, and `/rest/api/3/webhook/refresh` for extending their expiry. Note the word "recent": the reference describes the result as recent failed deliveries. It is also worth remembering that these webhooks auto-expire after 30 days unless refreshed.